The nightly job that summarizes a logistics company's delivery exceptions has no secrets in its code. It runs on a server where several teams have left login settings, and its owner wants to know which one Claude requests will use.

The Claude API SDKs for API version `2026-10-21` answer this with a fixed order. With no credential passed in code, C# v13, Go v2 and Java v3 (through `fromEnv()`) take the first match:

1. `ANTHROPIC_API_KEY`
2. `ANTHROPIC_AUTH_TOKEN`
3. `ANTHROPIC_PROFILE`
4. The workload identity federation variables
5. The active profile on disk

If the server sets both `ANTHROPIC_API_KEY` and `ANTHROPIC_AUTH_TOKEN`, the key wins and one warning appears. C# writes it to stderr, Java writes it to `System.err`, and Go logs it. To have the job pick up the token from the environment, the owner unsets `ANTHROPIC_API_KEY`.